A grocery delivery service suggests substitutions for out-of-stock items using Claude Opus 5.5, under custom limits set for its organization. The backend lead assumes that running Claude Opus 5.6 alongside it will add a second allowance, and that the custom numbers will have to be arranged again.

Neither assumption holds on the Claude API. Claude Opus 5.6 shares its rate limits with Claude Opus 5.5, and that includes any custom limits. The custom numbers therefore apply to `claude-opus-5-6` as well, and traffic to the two models counts against the same shared limits.

One limit is separate. Claude Opus 5.6 has its own ramp limit, so heavy traffic should move to it gradually. For the substitution service, that means routing a small share of orders to `claude-opus-5-6` first and raising the share in steps, instead of switching every order at once.